**Q: Our team's Claude token usage is higher than we expected, but we're wary of cutting back and getting worse answers. Any learning material on that balance?**

Claude Academy's "How context affects Claude's performance and cost" deals with this tradeoff. It is in the "Going deeper" part of the "How AI works" collection. Its starting point is that everything Claude knows about the world was either baked into the model during training or is part of the current context. From there it teaches where Claude's answers come from, where you might be using more tokens (the unit in which Claude usage is measured) than expected, and how to be intentional about the tradeoff between cost and quality.